**Fetching a role's permissions from the command line**

Retrieving a role's permissions from a shell with the Claude Compliance API takes three variables and a version header. `$ORG_UUID` and `$ROLE_ID` are placed in the URL, while `$ANTHROPIC_COMPLIANCE_API_KEY` follows the word `Bearer` in the `Authorization` header. The version header reads `anthropic-version: 2026-10-21`.

```bash
curl https://api.anthropic.com/v1/compliance/organizations/$ORG_UUID/roles/$ROLE_ID/permissions \
    -H 'anthropic-version: 2026-10-21' \
    -H "Authorization: Bearer $ANTHROPIC_COMPLIANCE_API_KEY"
```

This command is the example that the API reference gives for the endpoint called List Compliance Role Permissions.